**Is my company login a different kind of Claude account?**

A newly hired bookkeeper signs in to Claude with the login that her firm gave her. A colleague keeps calling it her "work account", and she wonders whether that is casual talk or a real category.

It is a real category. A Claude for Work account is one associated with an organization's Claude for Work plan, and that plan is either the Team plan or the Enterprise plan. Her firm subscribes to the Team plan, so her login is a Claude for Work account.

The label tells her who is in charge. On the Team and Enterprise plans, the organization's designated Primary Owner manages the account and all associated data, and use of the account is governed by the agreement between Anthropic and the organization.